**My director keeps asking who is really using Claude Cowork. Where do I find numbers, and is the dashboard all there is?**

The dashboard is one of two places where Claude Cowork activity appears, as Anthropic announced on April 9, 2026. In the admin dashboard, you can track Claude Cowork sessions and active users across various date ranges. The Analytics API goes deeper. It gives per-user Claude Cowork activity, skill and connector invocations, and DAU/WAU/MAU (daily, weekly and monthly active users), alongside the existing figures for Chat and Claude Code. For a question about which individuals use Cowork, the per-user activity in the Analytics API is the relevant data.